**Q: Which Claude Managed Agents quickstart shows the most API features without a chat framework in the way?**

A good candidate is `roadtrip-planner/` in Anthropic's claude-quickstarts repository. It plans national park road trips in a Next.js chat built directly on a session, with no chat framework and no database. Four API features appear on one screen:

1. Token streaming with `event_deltas`, passed through a thin SSE proxy.
2. Vault credentials injected at a header or in a JSON body, chosen with `injection_location`.
3. A per-session model override using `agent_with_overrides`.
4. A `multiagent` coordinator that hands its draft to a reviewer agent on the same event stream.